The `header` and `body` booleans under `injection_location` cannot both end up false on a Claude Managed Agents (beta) `environment_variable` vault credential. One location at minimum has to stay on, and any create or update that would switch off both fails with a 400 error. An explicit `null` fails the same way, whether it is given for the whole object or for one of the two fields, and the message says to "omit the field instead". Responses always include both fields, showing their resolved values.